Claude Opus and Claude Sonnet models supported by server-side fallback number five: Claude Opus 5.6, Claude Opus 5.5, Claude Opus 5, Claude Sonnet 5.6 and Claude Sonnet 5.5. Server-side fallback is the Messages API feature, currently in beta, that runs a refused request again on a fallback model and returns a single response. It is offered on the Claude API and on Claude Models on Google Cloud (Anthropic managed). Several Fable and Mythos models are also supported.